**I expected `inference_geo` to be a keyword argument on `client.beta.agents.create` next to `name` and `system`. Is that right for the Python SDK?**

It goes one level deeper. In Claude Managed Agents (beta), the inference geo pin is part of the `model` object, so you pass `model` as a dict holding both `id` and `inference_geo`. This creates an agent on `claude-opus-5-6` pinned to US inference:

```python
agent = client.beta.agents.create(
    name="Geo-pinned assistant",
    model={
        "id": "claude-opus-5-6",
        "inference_geo": "us",
    },
    system="You are a helpful assistant.",
)

print(f"Inference geo: {agent.model.inference_geo}")
```

Reading the value back follows the same nesting: the response reports it on the agent's `model` object, at `agent.model.inference_geo`. Using the field with a model that lacks support for it produces a 400 error.